**Triage briefing: first checks for a failing Zoom RTMS integration**

The Zoom Plugin is a partner-built Claude plugin, found in the GitHub repository anthropics/knowledge-work-plugins, for planning, building and debugging Zoom integrations. Its RTMS skill includes a troubleshooting guide that opens with quick diagnostics for five symptoms.

| Symptom | Likely cause | Fix |
|---|---|---|
| Connection fails | Invalid signature | Check signature generation |
| Duplicate connections | Slow webhook response | Respond 200 immediately |
| No data received | Wrong media type | Check the `media_type` bitmask |
| Connection closes | Missing heartbeat | Respond to `msg_type` 12 |
| Segmentation fault | Old Node.js | Upgrade to 20.3.0+ |

**Failed connections.** The telltale sign of a bad signature is a handshake that fails with `status_code` 3. RTMS expects an HMAC-SHA256 of the message `clientId,meetingUuid,streamId`, keyed with the client secret and written as hex, which in Node.js is `crypto.createHmac('sha256', clientSecret).update(message).digest('hex')`.

**Timeouts.** A WebSocket that times out is a different case from a rejected signature. Network issues, a firewall blocking WebSocket or an expired server URL can each be responsible. The matching responses are to test network connectivity, make sure the firewall permits WSS, and take the URL from a fresh webhook payload rather than from a cache.

**Duplicates and random drops.** These share one mechanism. When a webhook handler is slow to answer, Zoom retries the webhook, and the retry opens a second connection. Each stream permits just 1 connection, so the newcomer kicks out the original. For this reason the fix for duplicate connections is a webhook handler that responds 200 immediately.